**Q: In the loan form from the Zoom plugin's Form Completion Assistant guide, I assume the whole financial step is hidden from the agent. True?**

Not quite, because that step is only partially masked. The guide, in the partner-built Zoom plugin of Anthropic's knowledge-work-plugins repository, uses a four-step loan application to show selective masking with the Zoom Cobrowse SDK. In step 2, Identification, both the SSN and date of birth are masked. In step 3, Financial Information, the bank account number and routing number are hidden, while annual income and employer name stay visible. Masked inputs carry `class="pii-mask"`, and each has a note reassuring the customer:

```html
<input name="income" type="number" placeholder="Annual Income">
<input name="accountNumber" class="pii-mask" placeholder="Bank Account Number">
<small>🔒 This field is hidden from support agents</small>
```